Eduardo, a freelance web developer, used to start an agent in the background, step away, and return to find no trace of it in Claude Code's task list. He also couldn't open the MCP server menu from a background session and assumed something was broken.

One release explains both. Claude Code 2.1.208 (July 14, 2026) kept completed background agents listed in `/tasks` until cleanup, instead of having them vanish the moment they finish. It also stopped `/install-github-app` and the `/mcp` settings menu from opening in background sessions. A later release, 2.1.216 (July 20, 2026), made those two commands park a "needs input" request in the agent view when no client is attached to the background session.

On a current version, Eduardo runs `/tasks` to find finished agents and checks the agent view for waiting requests.